Told to press a button near the top-left of the screen, a podcast studio's agent lands roughly in the middle. The log shows every click at exactly double the intended distance from the corner. The agent runs Claude's computer use tool on a MacBook.

The cause is the macOS Retina display, which captures screenshots at a device pixel ratio of 2. The image has twice the resolution of the logical screen coordinates, and Claude answers in the image's pixels. A point Claude gives as (800, 500) corresponds to logical (400, 250).

Two corrections are available, and the developer picks one:

- Downscale the screenshot by 2x before sending it, so that Claude's coordinates already match the logical screen.
- Send the capture as taken, provided it fits the model's image limits, and halve the coordinates Claude returns before issuing the click.